**Memory as a context engineering strategy**

Memory, in context engineering for AI agents, is structured note-taking. The agent writes to persistent external storage, which lets it track progress across tasks and sessions without keeping everything in active context. Anthropic's API implements this strategy as the memory tool. Of the three strategies covered in the Claude Cookbook on context engineering (compaction, tool-result clearing and memory), it is the one suited to knowledge that needs to survive between sessions.